A per-case LLM auditor prompt is a template for checking the cases of an eval, one isolated model call per case. It carries three inputs, shown here with their placeholders:

```
PROMPT:
{prompt}

REFERENCE ANSWER:
{gold}

GRADER BEHAVIOUR:
{grader_description}
```

`{grader_description}` explains how the grader decides pass or fail. The template instructs the auditing model to be conservative and to flag an issue only when reasonably confident. For every issue, the model answers yes or no, and adds a one-line reason when the answer is yes.